Using more genes and raising `n_latent` (the latent dimensions) is the recommended response when datasets from different technologies fail to mix, a problem traced to system effects that are too strong. Lowering `n_layers` or using scANVI is the recommended response to over-correction, which is traced to an overly aggressive model. Both cause-and-fix pairs are listed in the troubleshooting table of the sysVI (System Variational Inference) reference in the scvi-tools skill, part of the bio-research plugin in `anthropics/knowledge-work-plugins`.